**Practice problems: administering Claude Platform on AWS**

**1.** A colleague wants to top up Claude Consumption Units (CCUs), the billing unit for Claude Platform on AWS, before a busy week. What do you tell them?

*Answer:* There is nothing to top up. CCUs aren't prepaid, and no balance or commitment exists. Usage is metered each hour, then invoiced after the fact once a month through AWS Marketplace on the AWS bill.

**2.** A workspace had a $1,000 monthly spend limit, yet its spend ended above $1,000. Is the extra amount owed?

*Answer:* Yes. Spend, valued at list prices, can need roughly 2 hours to catch up with recent usage. Requests keep succeeding in the meantime, and the overshoot is billed. Tier spend caps behave the same way.

**3.** An Admin wants a workspace spend limit with alerts to "all admins". What should they configure?

*Answer:* Role-based recipients don't exist on Claude Platform on AWS. They must first add at least one email address, either under **Workspace limits** or in **Email recipients** under **Organization limit**. The second option also covers an organization limit.

**4.** An IAM statement allows `List*` and `Create*` actions on three workspace ARNs. Does it enable the **Request higher limits** form?

*Answer:* No. The form's two actions, `aws-external-anthropic:ListAccountRateLimitIncreaseRequests` and `aws-external-anthropic:CreateAccountRateLimitIncreaseRequest`, each need a statement with `"Resource": "*"`. `AnthropicFullAccess` grants the pair. For every other policy, including other AWS managed policies, inspect the policy document.

**5.** You finish in one organization and need another. Where is the switcher?

*Answer:* The Claude Console has none for Claude Platform on AWS. Sign out, then sign in through the AWS Console with the IAM role belonging to the other organization's AWS account.